Claude in Chrome logs sales calls for a single day or for a backlog, and it can process multiple days of external meetings at once. A user who is logged into Google Calendar and Salesforce might write: "I've fallen behind on logging. Can you do this for all my external meetings from the past week? I'll review everything before our Monday pipeline meeting." Access to the extension extends to all paid plan users.